**Q: I'm new to this. The egress policy for my Claude Code self-hosted runners has a `<monitoring-namespace>` placeholder, and I'm not sure we even have monitoring. What goes there?**

That placeholder sits in the `ingress` list of `claude-runner-egress`, the NetworkPolicy applied to runner pods that use the self-hosted Agent Proxy (public beta). It names the namespace allowed to read the runners' health port, 8080. Put in your monitoring namespace. If no monitoring in the cluster reads the health port, delete the whole `ingress` list instead.

When you also scrape session metrics, add port `9464` to the list's `ports`:

```yaml
  ingress:
    - from:
        - namespaceSelector:
            matchLabels:
              kubernetes.io/metadata.name: <monitoring-namespace>
      ports:
        - port: 8080
          protocol: TCP
        - port: 9464
          protocol: TCP
```